In a C# request to `client.Beta.Sessions.Create`, each `BetaManagedAgentsFileResourceParams` object placed in the `Resources` list mounts one previously uploaded file into the new Claude Managed Agents (beta) session. The object's `FileID` property says which file to mount. Below, `meta` is the object describing the uploaded file, and `agent` and `environment` were created earlier.

```csharp
using Anthropic.Models.Beta.Sessions;

var session = await client.Beta.Sessions.Create(new()
{
    Agent = agent.ID,
    EnvironmentID = environment.ID,
    Resources = [new BetaManagedAgentsFileResourceParams { FileID = meta.ID }],
});
```